Two things keep the platform lead of a construction bid summarizer checking dashboards: whether the company's own encryption keys still work for Anthropic, and whether its storage buckets are healthy. One alert channel for both would replace the checking.

An organization webhook endpoint (beta on the Claude API, header `webhooks-2026-10-07`) receives the event types named in its `enabled_events`. The list is set when the endpoint is created or updated through the Admin API under `/v1/organizations/webhooks`. Two groups fit here:

* **Encryption key events** report that your key management service (KMS) keeps refusing one of your customer-managed encryption keys, or that the key works again.
* **Customer-owned storage events** report that one of your buckets failed Anthropic's daily check, or passed it again.

If the endpoint already exists with only key events, an update to `enabled_events` adds the storage ones.